To spot customized Claude caps, a report script at a craft-beer subscription service compares each workspace number with the company number and treats equal pairs as defaults. That guess misses any custom cap set to the same figure.

The Claude Rate Limits API states the origin outright. Each limit in a workspace listing has `type`, `value`, `org_limit` (the organization's value for that limiter) and `source`. A `source` of `{"type": "workspace"}` means an override is stored on the workspace. `{"type": "organization"}` means the value is inherited, and `value` then equals `org_limit`:

```json
{
  "type": "output_tokens_per_minute",
  "value": 800000,
  "org_limit": 800000,
  "source": { "type": "organization" }
}
```

Inherited values show up when `/v1/organizations/workspaces/{workspace_id}/rate_limits` is called with `include_inherited=true`. The default listing holds overrides only. The script, running with Admin API credentials, should branch on `source.type` and stop comparing numbers.